Before connecting an Azure workload to the Claude API through Workload Identity Federation, decode one of its Microsoft Entra tokens and read the `ver` claim. A value of `1.0` calls for the option **v1 (sts.windows.net)**. When Entra hands out v2.0 tokens, the right option is **v2.0 (login.microsoftonline.com)**. You make this choice in the Claude Console, where the **Connect workload** wizard presents both options in its **Token issuer** selector.